Certain settings in self-hosted Claude Managed Agents must be reversed before the new release stops, and TLS for the egress gateway is one example. Ahead of a rollback, find the steps for every setting added after the upgrade, and keep a record of each reversal. Those steps are in the documentation shipped in the new archive, while release-by-release extra work appears in that archive's changelog.